Reporting a failure is your job only for the tools your own code runs on the Claude API. For those client tools you return a `tool_result` with `is_error` set to `true`. When the failing tool is one Claude runs internally, such as web search, the API places the error within that tool's result block, and Claude in most cases moves to a different approach or explains the problem to the user. That is how errors work for server tools.